**Code review question. A teammate set a header as `X-Trace-Label`, and elsewhere we drop it using `omit` under the name `x-trace-label`. I flagged that as a bug, since the strings differ. Am I right? We use the `anthropic` Python SDK 1.x.**

On 1.x that code is fine. `omit`, which removes a header, matches the name case-insensitively, so `x-trace-label` removes `X-Trace-Label` just as the identical spelling would.

This follows the general header rule in 1.x of the Python SDK: names from `default_headers`, `extra_headers`, `with_options(default_headers=...)` and `ANTHROPIC_CUSTOM_HEADERS` are all merged without regard to case. One consequence is worth knowing: a different casing does not shield a header from `omit`, because the two spellings are treated as the same name.